**The downloads capability in Claude Code artifacts**

The downloads capability is what lets people save a file that a Claude Code artifact generates. An artifact is a live web page that Claude Code publishes from a session to claude.ai, and it runs under a strict Content Security Policy that limits what the page can do. When the page needs to offer a generated file for saving, Claude declares the downloads capability for that artifact.